Sending the outcome of a tool call to the Claude API's beta Messages endpoint takes only two required fields: a block type and an identifier in `tool_use_id`, limited to letters, digits, underscores and hyphens (`^[a-zA-Z0-9_-]+$`). Output can be added in `content`, failure can be flagged with the boolean `is_error` or with `status` (one or the other, never both), and `cache_control` and `toolset_name` may be included too. This block has `type: "tool_result"`, and its schema name is `BetaToolResultBlockParam`.

```json
{"type": "tool_result", "tool_use_id": "lookup-7", "is_error": true}
```